**The `state` attribute of `anthropic_beta_telemetry_destination`**

`state` is a read-only attribute of the `anthropic_beta_telemetry_destination` resource in the Anthropic Terraform provider, which is in public beta. The resource manages an OpenTelemetry destination, an OTLP/HTTP endpoint that receives spans from the workspaces it covers. `state` shows whether that destination receives deliveries, through two nested read-only attributes, `enabled` and `disabled`. Terraform does not change `state`, so it is absent from a configuration such as this one:

```terraform
resource "anthropic_beta_telemetry_destination" "example_beta_telemetry_destination" {
  endpoint_url = "https://gateway.example.com"
  workspaces   = { all = {} }
}
```

After the API disables a destination, use the Console or the API to enable it again.